Clio implements aggregation thresholds that require each insight to represent a meaningful diversity of users and inputs. This guards against the identification of an individual's specific usage patterns. The protection is relevant beyond Anthropic's own staff, because Anthropic may share aggregate, privacy-preserving insights about how its AI systems are being used with external audiences or with the public, as a way to further advance its mission.